**A cleanup script prints a notice, and a setting follows the model**

An IT technician's maintenance script calls a Claude Code purge command and now prints a notice. Separately, she set an auto-compact window, switched models, and found that the other model had a different setting.

Both come from Claude Code 2.1.288. The release renamed `claude project purge` to `claude purge`. The old name still works and prints a notice, so her script is not broken, and she can change it to the new name:

```bash
claude purge
```

The release also changed `/autocompact` to save the auto-compact window per model, so each model keeps its own setting when she switches. If she wants the same window on two models, she sets it with `/autocompact` on each of them.